**Floor view in the daily-production-report skill**

The floor view is part of the `daily-production-report` skill in the Claude for Manufacturing plugin, kept in the GitHub repository anthropics/claude-plugins-official. It redraws a plant's own floor as a clean schematic and puts each machine's numbers at the spot where that machine stands. Nothing on it is freshly calculated. Every number shown is a row of the figures block, the set of values the report has already computed. The skill's reasoning is that a supervisor grasps "the bottleneck is the second machine in Cell B" more quickly from a map than from a table.